**Q: We've settled our main question, but I'm fuzzy on what secondary objectives and endpoints are supposed to add. How does the NIH/FDA template in the anthropics/healthcare clinical-trial-protocol skill describe them?**

Secondary objectives, in that template's definition, are goals that will provide further information on the use of the intervention. The secondary endpoints that measure them should be clearly specified and may relate to efficacy, safety or both. The template describes two things they can do. They may provide supportive information about the study intervention's effect on the primary endpoint, which is the measure used to conclude that the study met its objective. They may also demonstrate additional effects on the disease or condition. The template asks for a brief explanation of why the secondary endpoints were chosen.